A build-automation agent starts overwriting release artifacts, and the developer freezes it. The history marks its last actions as interrupted, yet a file's timestamp is later than the freeze.

A pause on a self-hosted Claude Managed Agents server doesn't guarantee that commands stop. For running commands, the release's sandbox images usually end them at once, or within about 30 seconds if the worker still responds. Other workers can let them finish.

Queued work has its own gap. While the agent's `status.type` is `pausing`, any worker can start a queued command or file write, including one that the session history shows as interrupted.

The response is the same for both cases. Stop the sandbox yourself, then check whether the last tool calls took effect, here by inspecting the artifacts directly.